**Workflows and Agents: Two Architectures for Applications Built on the Claude API**

A developer building an AI-powered application with the Claude API often has to choose between two architectural approaches, called workflows and agents. Each has its own advantages and trade-offs, and they suit different scenarios.

A *workflow* is a predefined series of calls to Claude, designed to solve a known problem or a known set of problems. The developer uses one when the flow of steps can be pictured ahead of time, meaning that the exact sequence needed to finish the task is already known. The method is decomposition. One big task is broken into much smaller and more specific subtasks, and each step concentrates on a single area. With only one subtask in front of it at a time, Claude works more precisely, which generally leads to higher accuracy.

An *agent* moves the planning from the developer to Claude. Claude receives a set of basic tools and is expected to formulate its own plan for using them to complete the task. The developer does not know exactly which tasks will arrive, so the system has to be more adaptive than a workflow.

That arrangement makes agents far more flexible at completing tasks. Claude can combine its tools in unexpected ways and so handle a wide variety of requests, and the user experience is more flexible as well. The cost is that agents have a lower successful task completion rate than workflows do.